**Which Java classes change an existing MCP OAuth vault credential**

Replacing the access token, expiry and refresh token of an MCP OAuth credential in a Claude Managed Agents vault (a credential store) calls for different classes than creating it did. Creation in the Anthropic Java SDK's beta API uses `BetaManagedAgentsMcpOAuthCreateParams` with `BetaManagedAgentsMcpOAuthRefreshParams`. An update uses `BetaManagedAgentsMcpOAuthUpdateParams` with `BetaManagedAgentsMcpOAuthRefreshUpdateParams`.

```java
var newRefresh = BetaManagedAgentsMcpOAuthRefreshUpdateParams.builder()
    .refreshToken(newRefreshToken)
    .build();

var params = CredentialUpdateParams.builder()
    .vaultId(vault.id())
    .auth(BetaManagedAgentsMcpOAuthUpdateParams.builder()
        .accessToken(newToken)
        .expiresAt(newExpiry) // OffsetDateTime
        .refresh(newRefresh)
        .build())
    .build();
```